**Q: Terraform refuses to destroy my `anthropic_beta_memory_store`. Why, and how do I get rid of it?**

That's `deletion_protection`, a Boolean argument that defaults to `true` in the Anthropic Terraform provider. While it is `true`, Terraform refuses to destroy or replace the memory store (the container holding an agent's memories), because either action deletes the store.

Removal takes two steps, in order. Set the argument to `false` and apply that change first:

```terraform
resource "anthropic_beta_memory_store" "example_beta_memory_store" {
  name                = "team-runbooks"
  deletion_protection = false
}
```

Once that change has been applied, you can destroy or replace the store.